**Which field controls whether a custom tool in Claude Managed Agents needs approval, and where does it go in the JSON?**

The field is `permission_policy`. Each custom tool (a tool that your application executes) takes its own, placed beside `input_schema` and not inside it. It has three options: `always_allow`, `always_ask` and `auto`. A tool that omits the field gets `always_allow`, the default.

```json
{
  "type": "custom",
  "name": "cancel_order",
  "description": "Cancels an order and removes it from the shipping queue.",
  "input_schema": {
    "type": "object",
    "properties": { "order_id": { "type": "string" } },
    "required": ["order_id"]
  },
  "permission_policy": { "type": "always_ask" }
}
```

Your client sees the decision as `evaluated_permission` on each `agent.custom_tool_use` event and has to check it before running the call. If the SDKs' session tool runner or environment worker serves the tool, move to the latest SDK before setting `auto` or `always_ask`.